In 2025 a staff engineer tried to have AI move her company's services off an old framework, and the attempt stalled. A colleague now proposes trying again, and she wants to know whether anyone's experience has changed.

Block's experience did, according to Bradley Axen, its Head of AI Capabilities. In an Anthropic interview dated October 8, 2026, he said company-wide migrations with AI were a long-held dream that "rarely panned out" in 2025. Before Claude Fable 5, he said, a problem had to be particularly well shaped for frontier models to really shine. In 2026, AI became a major part of how Block runs all large-scale code migrations. At Block, a migration might mean hundreds or thousands of individual pull requests (proposed code changes) across multiple repos and millions of lines of code. Axen named scale as the biggest thing that changed with Claude's newer frontier models.